The `clear_tool_inputs` option decides whether a tool call's parameters are cleared along with its result. It belongs to `clear_tool_uses_20250919`, the tool result clearing strategy of context editing, which the Claude API offers in beta with the header `context-management-2025-06-27`. The default is `false`, so only results are dropped and Claude's original tool calls stay visible. Turning the option on clears the parameters too, as in this Python edit:

```python
{
    "type": "clear_tool_uses_20250919",
    "clear_tool_inputs": True,
}
```